A team that wants to measure its Claude app but has no eval runner yet does not need to write one from an empty file. The project-specific work comes down to loading the test cases, running the app against a case, and grading the result. In the claude-api skill, those jobs correspond to the functions `loadCases`, `runCase` and `gradeCase`, which the developer fills in after copying `shared/evals/report/runner-scaffold.mjs` into the project repository.